**I'm guessing the Zoom for Claude connector only finds meetings if I type the exact title. Is that how it works?**

No, exact titles aren't the search method the listing describes. The Zoom for Claude connector lets users search their Zoom meetings using natural language, so a request can describe the meeting in ordinary words. After a meeting is found, the connector can retrieve its assets, and the Claude marketplace listing names AI summaries, docs, recordings, and whiteboards as examples. Someone might ask Claude for the Zoom meeting about the product roadmap and then request the whiteboard and AI summary from it.